**Q: If I set `fallbacks` to "default" in the Claude API, every refused request gets retried on another model, right?**

Not every one. With the `fallbacks` parameter set to `"default"`, the Claude API retries a declined request on the fallback model that Anthropic recommends for that request's refusal category. Some categories have no recommended fallback, and for those the refusal stands. An application using this mode can therefore still receive refusals. Whether a retry happens depends on the category of the refusal and on whether Anthropic recommends a model for it. Anthropic announced this mode on July 24, 2026, with server-side fallback in beta, and the mode needs the `server-side-fallback-2026-07-01` header.